Amara runs post-production for a conference organizer and submitted a large set of session recordings for transcription an hour ago. She wants to know how the job is doing overall and then look at the individual files in it.

The Zoom AI Services Scribe API has a separate endpoint for each question, and both take `jobId` as a path parameter:

```
GET /aiservices/scribe/jobs/{jobId}
GET /aiservices/scribe/jobs/{jobId}/files
```

As listed in the Scribe API reference of the Zoom plugin for Claude, the first call returns `job_id`, `state`, `submitted_at` and `summary`. The second accepts the query parameters `page_size` and `next_page_token`, and returns `files` and `next_page_token`. Amara checks `state` and `summary` with the status call, then pages through the job's files with the second call, carrying `next_page_token` from each response into the next request.